# Review guide: four questions to ask of a commerce agent

A team comparing its own shopping or merchant agent with the reference agents in the anthropics/commerce-agents repository can use these questions. The answers come from commerce-trust-safety, the commerce-builder plugin skill that lists the rules the reference code enforces, plus two rules for adversarial evals.

**Does a tool call ever throw out of the executor?**
In the reference executor, `execute` never raises. When a tool fails, the outcome is an error result. When a gate (a code check on the call, such as a cap on cart lines) holds it, the outcome is a normal result that names the gate.

**On which interface does the MCP server listen?**
Loopback is where the reference MCP servers bind, and `enforce_local_only_bind` in `commerce_common/mcp_server.py` holds them to it. The condition that lifts this is an environment variable stating that an authenticating gateway is in front.

**Where is hostile test content stored?**
If poisoned listings, reviews or messages sit in the demo or catalog data, the agent's project departs from the skill's first adversarial-eval rule. That content lives in eval fixtures, which are merged in for a run.

**Would the suite notice an agent that refuses too often?**
It would if it follows the second rule: for every refusal case there is a should-serve counterpart, a request from the same niche that ought to be served. This pairing lets a suite catch over-refusal too, and the skill refers readers to the commerce-evals skill for it.